**Ways to get skills and plugins into employees' hands**

After a skill or plugin for Claude is ready, admins need a route to deliver it. They can supply a skill to users themselves, which is known as an admin-provisioned skill. They can restrict a plugin, a bundle of skills and connectors, to particular groups such as Legal or Engineering, which makes it a group-scoped plugin. The third route for distribution is a GitHub-synced marketplace.